**Our logs are full of IDs. How do I recognise the one for a Claude Managed Agents environment, and which Java call produces it?**

Look for the prefix `env_`. The ID comes from `environment.id()` on the object returned by the beta method `client.beta().environments().create` in the Anthropic Java SDK:

```java
var environment = client.beta().environments().create(EnvironmentCreateParams.builder()
    .name("my-dev-env")
    .config(BetaCloudConfigParams.builder()
        .networking(BetaLimitedNetworkParams.builder()
            .allowPackageManagers(true)
            .allowMcpServers(true)
            .build())
        .build())
    .build());
System.out.println("Environment ID: " + environment.id()); // env_...
```

The string `my-dev-env` is the name that you chose, and the `env_...` value is the ID that the call returns. All three builder classes are imported from `com.anthropic.models.beta.environments`. For routine provisioning, the recommended route is a version-controlled environment file synced with `ant apply`.